Claude asks first when a request would update a Flipsnack flipbook collection, swap out its reader permissions (the list of people allowed to read a private collection) or delete it. The reason is that these three operations carry a destructive marking. The marking belongs to the Flipsnack connector in the Claude marketplace, which lets users work from Claude with the flipbooks in their Flipsnack account.